About 40% lower running cost than Claude Opus 5 on typical workloads, combined with performance at the level of Claude Fable 5.1 on most work, is how Anthropic characterizes Claude Opus 5.5. Two different models serve as reference points in that description: Fable 5.1 is the yardstick for quality of work, while Opus 5 is the yardstick for cost. Both comparisons are Anthropic's own claims about its model.